**Keeping track of parallel Claude Code sessions**

Someone running multiple Claude Code sessions at the same time can lose track of them, including which one is waiting for a reply. Anthropic's answer in the Claude Code command-line interface is a single screen from which the user runs sessions in parallel, moves them to the background, and spots the ones that need input. That screen, released as a research preview in May 2026, is called agent view.